**Test plan for a Claude Tag API client wrapper**

The wrapper reads and updates Slack channel settings through the Claude Tag API (beta, Claude Enterprise organizations only). The `include_inherited` query parameter switches a `GET` from stored values to the values that apply after inheritance.

*Parameter handling*

1. A setup or update never carries `include_inherited`, because the API answers `400`. Those responses are always parsed as stored values.
2. A non-boolean value is rejected locally, since it also returns `400`.
3. A `503` on a read with `true` means that a level couldn't be read. The wrapper resends the request.

*Sources*

4. Every channel and workspace fixture includes `sources` (`Sources` in C# and Go), the record of which level each value comes from.
5. For any setting but instructions, a stored read names the object itself when the setting is set and gives `null` otherwise. An inherited read names the level that sets it, or `{"type": "default"}` if none does.
6. The wrapper never splits joined instructions by their source list, which gives order without boundaries. It fetches a level's stored values for that level's text and points users to claude.ai for the Slack defaults.

*Extra levels*

7. Code channel fixture: a channel started from a parent channel. While the parent is public and in the same workspace, it sits between the code channel and the workspace. Assert that only instructions and the environment come from it.
8. Enterprise Grid fixture: neither the channel nor its workspace sets `enabled`, and the same channel stores `true` under another Grid workspace. Assert that the inherited read returns `true` over the Slack defaults and that no other setting crosses over. The wrapper marks the result as uncertain, because in channels shared across workspaces Claude might follow the Slack defaults alone without any response showing it.